**Q: I have a Claude Code plugin installed, but one of the plugins it depends on is missing. Do I need to uninstall and start over?**

No. Since Claude Code 2.1.117, running `plugin install` on a plugin you already have installs any missing dependencies instead of stopping at "already installed". That release also made `claude plugin marketplace add` auto-resolve missing dependencies from your configured marketplaces, which are the catalogs that plugins are installed from.

The previous release had covered two other routes. In version 2.1.116, `/reload-plugins` and background plugin auto-update began to auto-install missing plugin dependencies, drawing on marketplaces you had already added. For your case on 2.1.117, repeating `plugin install` for the existing plugin fills in what is missing.